A developer is setting up a back-office assistant for an online furniture shop. The owner keeps asking more than "how did we do this week?" She wants to know why sales dipped and which part of the business caused it. The developer finds instructions for such questions in Anthropic's GitHub repository anthropics/commerce-agents, in `merchant-agent/skills/performance-insights/SKILL.md`. This `performance-insights` skill belongs to the merchant agent, the agent built on Claude that a business's staff use to run the back office. It covers explaining performance beyond the snapshot: why a metric moved, which segment drove it, pace against a comparable, progress against stated goals, and breakdowns of sales, traffic, conversion or their equivalents. The skill is not needed when the snapshot's headline figures and prior-period change already answer the question.